A QA tester has a few minutes to judge whether a new build of a webinar page is healthy enough for fuller testing. He wants a handful of fast checks that cover the basics.

The Meeting SDK Web 5-Minute Preflight Runbook from the Zoom plugin for Claude calls these quick probes, and it lists three for a Zoom Meeting SDK Web integration:

- Init/auth (SDK initialization and authentication) succeeds before any join/start attempt.
- The join/start flow completes once on the target platform without stale state.
- Core media controls (audio, video, share) respond to expected events.

The tester first confirms that initialization and authentication succeed ahead of joining. Next he joins or starts a session on the platform being shipped and watches for leftover state. Last, he exercises audio, video and share and confirms that each responds.